**Q: Is there any situation where the single-agent-loop-kit just stops and won't change the system?**

There are two, both named in the Baseline step of Anthropic's kit. If the system cannot be run on a test request outside production, there is nothing safe to score against. If nobody can say what a correct outcome is for the common requests, there is nothing to grade. In either case the skill tells Claude to say so plainly, write it at the top of `PLAN.md` as what blocks the plan, leave the audit as a reading of the code, and make no change. The step explains the rule in one sentence: "A change without a score is an opinion."